**`grant_type=authorization_code` at Zoom's token endpoint**

The `authorization_code` grant is the request that turns a Zoom authorization code into a token in the User OAuth flow. The Zoom plugin's authentication-flows guide shows it as a POST to `https://zoom.us/oauth/token`. The request has an `Authorization: Basic` header containing base64-encoded `CLIENT_ID:CLIENT_SECRET`, a form-encoded content type, and a body that includes the code and the app's callback URL as `redirect_uri`:

```bash
curl -X POST "https://zoom.us/oauth/token" \
  -H "Authorization: Basic $(echo -n 'CLIENT_ID:CLIENT_SECRET' | base64)" \
  -H "Content-Type: application/x-www-form-urlencoded" \
  -d "grant_type=authorization_code&code=AUTH_CODE&redirect_uri=https://yourapp.com/callback"
```